# Checklist: a developer's Claude Code session doesn't match policy

An administrator deployed managed settings, the organization-wide settings for Claude Code, and then saw a developer working with different values. Go through these explanations in order.

1. **Was it Claude Code at all?** Managed settings govern Claude Code only. API calls made from any other tool are outside their reach.

2. **Is the effort level different?** A managed `effortLevel` is just a default. The developer may have passed `--effort`, run `/effort`, or set `CLAUDE_CODE_EFFORT_LEVEL`. To impose a ceiling, deploy `maxEffortLevel`. On Claude Code v2.1.267 or later, the lowest cap in any admin source applies, a lower cap in the developer's own settings or `--settings` is honored, and no source can raise it.

3. **Is the auto-compact window different?** `autoCompactWindow` is also a default, changeable through the `--autocompact` flag or the `CLAUDE_CODE_AUTO_COMPACT_WINDOW` environment variable. Give that variable a value under managed `env` to limit it; the managed value overrides the flag as well. Expect a separate precedence rule in Desktop and self-hosted runner sessions.

4. **Did the API key come from the repository?** Someone who runs Claude Code with a Console organization's API key supplied by a repository's settings can lose server-managed settings.

5. **Was the cache edited?** Server-managed settings have a local cache, and a developer's change to it can take effect at startup.

Two commands on the developer's machine help with the investigation. `/status`, run in the CLI in a terminal, shows which managed source Claude Code selected, and `claude doctor` lists what it dropped.